`examples/support-desk/example-run/as-tool/` is a folder in the GitHub repository anthropics/single-agent-loop-kit. It holds the second real recorded run of the kit's support-desk example, kept beside the first one. The run covers a fresh baseline, meaning the system as it started, and one change in which the `diagnostics` subagent is called as a tool. Its README tells readers to open it after their own audit and not before, because the plan stored there gives away the verdicts.